When in-house litigation counsel receive a demand letter, they need to know what it says, whether it connects to a matter already in their portfolio, how much merit it has, and how to respond. Anthropic's claude-for-legal repository on GitHub covers those questions in one triage workflow: field extraction, a portfolio cross-check, a merit assessment, and a set of response options with one recommended. Demands that warrant escalation pass to `matter-intake` or `demand-intake`. The workflow is the `demand-received` skill of the litigation-legal (Litigation Counsel) plugin.